Every week, Lucía pastes her statistics problem set into a chatbot and copies the solutions. Her homework grades are high, but on the midterm she could not start half the questions. She wants to keep using AI without ending up in that position again.

Her problem is one that the Claude Academy course AI Fluency for students addresses directly. One of its learning outcomes is telling apart two uses of AI: having it do the work for you, and using it to genuinely learn. The course teaches students to treat AI as a thinking partner, one that strengthens their learning and career development and does not take the place of their own critical thinking and creativity. Taking the course would show Lucía how to use AI to understand concepts more deeply, which is what her copied solutions never gave her.